# Worked Example: A Skill Inventory with Versions and Origins

A platform team wants Terraform to print every skill it can list, with a readable label, the newest version and the origin of each. The team uses the `anthropic_beta_skills` data source from the Anthropic Terraform provider, which is in public beta.

```hcl
data "anthropic_beta_skills" "inventory" {
  max_items = 0
}

output "inventory" {
  value = [
    for s in data.anthropic_beta_skills.inventory.items : {
      label   = s.display_name
      version = s.latest_version_id
      origin  = s.source.type
    }
  ]
}
```

**The count.** Setting `max_items` to 0 fetches all items, exactly as omitting it would. A positive number would instead act as the maximum to fetch.

**The label.** No fallback is needed for `display_name`, because a skill created without one takes its label from the SKILL.md frontmatter `name`. The label is one line of up to 255 characters. The output is a list rather than a map keyed by label, since display names are not unique.

**The version.** A Skill always contains at least one Skill Version, so `latest_version_id` is never missing. It identifies the newest version, the one a `latest` reference resolves to.

**The origin.** An item's `source` is an object, so the code reads `s.source.type`. A row showing `"custom"` was authored by the platform user and is private to their workspace. `"anthropic"` indicates a shared, read-only Skill published by Anthropic, and `"anthropic_example"` indicates one of Anthropic's sample Skills. Any row with `"plugin"` was resolved from an installed plugin.